**What the number 8 means for agent memory in Claude Managed Agents**

Eight is the ceiling to plan around when dividing an agent's persistent memory among teams, projects, or shared references. A design that calls for nine separate collections in one session exceeds what is supported. A shared standards collection plus a writable one for the current user takes up two of the eight. This cap applies to the number of memory stores, a beta feature of Claude Managed Agents, that are attached to each session.